A senior copywriter has left a marketing agency, yet her teammates can still open the projects and chats she had shared with them in Claude. The agency's admin wants a record of this handover. The Claude Compliance API logs it as `org_user_shares_retained` in the activity feed. This activity is recorded when a member left or was removed from the organization while projects, skills, plugins or chats they had shared were still shared, and those shares were kept. It covers voluntary departures and removals alike. The `user_id` field, always present, is the tagged ID of the departed member. To list these events, the admin sends:

```
GET /v1/compliance/activities?activity_types[]=org_user_shares_retained
```